If the Claude TypeScript SDK stops waiting for a response, the client timeout is caught with `APIConnectionTimeoutError`. To cover that timeout along with any other connection failure ahead of a response, use `APIConnectionError`. A status such as 402 has no class to itself, so catch the broad class and compare its `status` value. The broad class also handles HTTP error responses, stream error events, and those connection failures, though it misses a dropped stream. It is `APIError`, found like the others on `Anthropic`.